An invoice-entry tool asks Claude to produce records in a fixed structure. A turn ends with a reason that the developer's code does not recognize, and her loop has no branch for it.

The `stop_reason` value `schema_enforcement_failed` on the Claude API means the output never matched the schema. A loop over the beta tool runner in the TypeScript SDK (`client.beta.messages.toolRunner` with `stream: true`, which executes tool calls) should stop on it and skip the retry. The comparison casts the field to `string`:

```typescript
class TruncatedToolInput extends Error {}

const message = await messageStream.finalMessage();
if ((message.stop_reason as string) === "schema_enforcement_failed") {
  throw new TruncatedToolInput("output never matched the schema");
}
```

`messageStream` is one turn's stream from the outer loop. If a `catch` block re-issues turns after dropped connections, it should rethrow when `err instanceof TruncatedToolInput`, just as it rethrows `Anthropic.APIError`.